# Troubleshooting Claude Design

Claude Design creates designs, prototypes and one-pagers on a canvas beside a chat with Claude. These entries cover four common obstacles.

**Claude isn't picking up my inline comments.**
An inline comment is a targeted request left by clicking a specific part of the canvas, which is quicker than describing the spot in chat. An intermittent issue can make comments vanish before Claude reads them. The known workaround is to paste the feedback directly into the chat.

**The Artifacts tab shows no Design template.**
Click "New" in the top right. If you see your library instead, open it and select "Artifacts" if tabs are present. You can also skip the tab: ask for a design in a conversation, or select Output > Design in the message box, and Claude builds it beside the conversation.

**I can't change sharing settings on my phone.**
The Claude app for iOS and Android lets you request a design in any conversation, return later for the result, view it full screen in the Artifacts tab and edit it. Sharing settings must be changed in Claude on web or desktop.

**My design system from the standalone version is missing.**
The fix depends on your plan and setup:

- On a paid plan, move it from the Artifacts page in Claude. Claude can then use it in any chat, including in Claude Code.
- With the HIPAA-ready configuration, design systems move only when an Owner or Primary Owner uses "Move everything."
- On the Free plan, design systems are not included in Claude, but you can download the ones you own.